Elena, a wildlife photographer, keeps thousands of large image files in a folder that she used to create a Claude Cowork project. When she notices that Claude Desktop has moved the project into her Claude account, she worries that the photos were sent over her slow rural connection or taken off her drive.

Neither happened. When Claude Desktop moves a local Cowork project to the account, the project's folders and files stay on the computer, and nothing is uploaded or deleted. Earlier sessions on that computer stay there too, listed under the project in Claude Desktop, which is where Elena finds last month's captioning work.

This automatic move takes place in Claude Desktop on Pro, Max, and Ultra plans, and on Team and Enterprise plans once Chat and Cowork unified is on for the user.